Devon manages a small landscaping firm and wants to compare each month's growth report with the previous one, so he needs to know where each kind of information will appear.

The output template of the growth-pulse skill, part of Anthropic's Small Business plugin, sets that order. The report opens with a heading and one sentence on what the period actually says about the growth engine. Four headed parts follow, then an appendix:

```
## Growth pulse — <period>

<One sentence: what this period actually says about the growth engine.>

### The numbers
### What's working
### What isn't
### Do these three things

<Appendix: sources unavailable this run, if any.>
```

The appendix appears only when some data source could not be used in that run. Devon can look at the top for the verdict and near the bottom for the actions.